In the clinical-note-extract skill from Anthropic's anthropics/healthcare repository, each schema field has this shape:

```
{desc, finding?, check?}
```

`desc` says what to look for, in the note's own terms. Setting `finding: true` means the assertion gets classified. `check` tells the validation step how to test the value and is open-ended:

```
{kind: "terminology"|"range"|"date"|"pattern"|"enum"|..., ...params}
```

The skill tells Claude to confirm the schema with the user before any extraction begins.